Two sibling organizations belong to a chain of fitness studios, and one job verifies both of their logs. The developer asks whether a good signature is enough to show that a signed statement belongs to the right sibling.

It is not. In the Access Transparency transparency log (beta) on Claude Platform, a checkpoint is the signed statement of a log's size and root hash. A valid signature from a key in Anthropic's published key fingerprints proves that the checkpoint came from Anthropic's transparency log service. The tie to one organization comes from the origin line inside the signed checkpoint.

The job needs both checks. For each organization, it builds `axt.anthropic.com/<organization UUID>` from the UUID shown on the Organization page in the Claude Console and compares the checkpoint's first line with that string. The expected origin must never be read from an API response.